**Giving an upload a limited lifetime on the Claude API**

A batch job that uploads working files it needs only briefly can set an expiration at upload time. In the Files API, as of August 19, 2026, the parameter for this was `expires_in_seconds`, and the resulting file object showed the expiration in `expires_at`. One condition applied: the request had to omit the `files-api-2025-04-14` beta header, because expiration was part of the format used without it.